**Giving a Bedrock session a writable S3 output folder**

When an agent's finished work should land in Amazon S3, attach the folder at the moment you create the Managed Agents session (beta) on Amazon Bedrock, because a session's resources cannot be changed afterward. You state the S3 location, the bucket's Region, the sandbox path, a writable mode and a flag that marks the folder as output. These go in one item of the `resources` array of `POST /anthropic/v1/sessions`, and the item's type is `s3_mount`:

```json
{"mount_as": "read_write", "mount_path": "/mnt/outputs", "region": "us-east-1",
 "s3_uri": "s3://acme-agents/outputs/{session_id}/", "type": "s3_mount",
 "description": "The finished claim report", "is_output": true}
```